**Q: Honestly, I only care about seconds right now. Why would I need a quality eval to make my Claude API feature faster, and how would I even get one?**

You need one because no latency lever on the Claude API is free. A stopwatch shows whether the wait fell, but only an eval, a test of answer quality on your workload, shows whether the answers held up. Without an eval, a change's effect on quality is unchecked, so the change stays a proposal and its timings carry the label "quality not checked".

A project that has no eval can build one with this command:

```
/claude-api build-eval
```

Caching, streaming and limits all need the same quality check.